A cache read on Claude Fable 5.2 or Claude Mythos 5.2 means either a cache hit or a cache refresh, and both are billed at $0.20 USD per million tokens. The price equals 0.025 times the models' base input price of $8 USD per million tokens. The multiplier isn't new with the 5.2 models: Claude Fable 5.1 and Claude Mythos 5.1 also apply 0.025 to their base input price.